**A 400 error after replaying Claude's reasoning**

A follow-up request to the Claude API can fail with this 400 `invalid_request_error`:

```
messages.1.content.0: Invalid `signature` in `thinking` block
```

One cause is a thinking block (the block holding Claude's reasoning) that was altered before being replayed. Very little alteration is needed. In a Claude Cookbook experiment with Claude Sonnet 5.5, overwriting four trailing characters with "AAAA" triggered the rejection. The remedy is to resend each thinking block exactly as received, which in the Python SDK means using `response.content` untouched as the assistant turn. The field that failed verification is the block's `signature`.